When a `claude -p` run that loads a mod keeps going beyond the limit you gave it, an outdated Claude Code may be the cause. Run `claude --version` and update if the number is below v2.1.304. Two behaviors depend on the version: refusing the mod's prompts at the limit needs v2.1.299 or later, and counting the turns of mod-spawned subagents toward `--max-turns` needs v2.1.304 or later.